"Core MCP features" is the opening part of the Claude Academy course "Model Context Protocol: Advanced Topics", where MCP stands for Model Context Protocol. It treats three topics, and each gets a lesson followed directly by a walkthrough. The six lessons run in this order: "Sampling", "Sampling walkthrough", "Log and progress notifications", "Notifications walkthrough", "Roots" and "Roots walkthrough".